A beekeeping log app turns hive inspection notes into a short summary and appends the words to a panel as Claude writes them. Its developer loops over every stream event and discards whichever ones carry no text, which takes more lines than the display code does.

The Claude API's TypeScript SDK has a shortcut: register `stream.on("text", ...)`. The `text` event hands the listener just the delta string, meaning the newly generated piece of text. Nothing has to be picked out of `content_block_delta` events by hand.

```typescript
const stream = client.messages.stream({
  model: "claude-opus-5-6",
  max_tokens: 64000,
  messages: [{ role: "user", content: "Summarize: hive 3, queen seen, brood patchy" }],
});

stream.on("text", (delta) => appendToPanel(delta));

const finalMessage = await stream.finalMessage();
```

Here `appendToPanel` is the app's own function. The last line waits for the complete message.